**Q: I want to know how much of our Claude bill is tokens and how much is web search or code execution. What happens if I also want the tokens split up?**

Two `group_by[]` values on the Claude API's beta endpoint `GET /v1/organizations/analytics/cost` handle this:

- `cost_type` returns one row per cost component: tokens, web search, code execution, and `session_usage`, which is Claude Managed Agents session time.
- `token_type` returns one row per token type, each with `cost_type: "tokens"`.

Combine both and you get the per-token-type rows plus the web-search, code-execution and session-usage rows. Neither dimension counts toward `limit`, the page-size parameter, so a page can hold more rows than `limit`.

```
GET /v1/organizations/analytics/cost?starting_at=2026-03-01T00:00:00Z&group_by[]=cost_type&group_by[]=token_type
```